Apache 2.0 is the open source license under which Anthropic releases many of its published skills for Claude. A skill here means a self-contained folder with a `SKILL.md` file that gives Claude instructions and metadata for a particular task. The collection in question is the GitHub repository anthropics/skills, and the licensing statement appears in that repository's README.